Anthropic's open-source legal plugin for Claude and Claude Code includes a ready-made command for reviewing agreements against a firm's playbook. In Anthropic's guide "The AI investment firm", that review consists of three steps: Claude checks trading and deal agreements against the firm's playbook, flags deviations from it, and drafts redlines.